# How to build a dashboard for on-demand Claude Code runners

These steps are for a Claude Code self-hosted environment (public beta on Team and Enterprise plans) where the on-demand orchestrator starts runners as cloud sessions queue, and each runner is one-shot: `--capacity 1` with the default `--drain-grace-sec 0`.

**1. Leave the terminal counters out of your totals.** `sessions_completed_total`, `sessions_failed_total` and `sessions_interrupted_total` increment only at session end. A one-shot runner exits moments later, so a scrape interval of 15 to 60 seconds rarely records the change.

**2. Chart throughput from the orchestrator.** It lives long enough for `rate()` to mean something:

```text
rate(claude_code_self_hosted_orchestrator_spawn_hooks_total{result="ok"}[5m])
```

Title the panel "successful spawns" and not "sessions". The counter adds one per successful `spawn-runner` hook, and pre-warming or repeated spawns for the same session make it differ from session counts.

**3. Chart utilization from two runner gauges.** Plot them against each other. Both are valid at every scrape, however briefly a runner lives:

```text
sum(claude_code_self_hosted_runner_active_sessions)
sum(claude_code_self_hosted_runner_capacity)
```

**4. Chart backlog and add an alert.** Queue depth is `claude_code_self_hosted_orchestrator_pool_pending_sessions`; `pool` in a metric name refers to the environment. Alert on any value above zero for the circuit-broken series:

```yaml
groups:
  - name: claude-code-backlog
    rules:
      - alert: CircuitBrokenSessions
        expr: claude_code_self_hosted_orchestrator_queue_circuit_broken_sessions > 0
```

**5. Do not copy steps 2 and 4 to an environment without the orchestrator.** The `orchestrator_*` series exist only where the on-demand orchestrator is running.